**Q: Long prompts in our Claude for M365 audit traces end in "…[truncated]". Can I just set the limit to something huge?**

Only up to 32,000 characters. By default, the add-in truncates prompt, reply, tool-input, and tool-output attributes in its OpenTelemetry data at 4,000 characters each and marks them with a trailing `…[truncated]`. Set the `otlp_attr_max_chars` configuration key to a positive integer to change the cap. Values are clamped to between 256 and 32,000.

Before raising it, confirm that your collector and tracing backend accept attribute values of the configured size. Many backends truncate or drop over-limit attributes at ingest, and a dropped span is lost from the audit trail entirely.